Each evening, a construction site coordinator named Darnell follows a written routine: total the crew hours with a little script, then fill in the daily report template. His company's developer wants Claude to take over the whole routine through the Claude API, script included.

A Skill suits this. On the Claude Platform, a Skill is a playbook for a procedure, something like "generate the daily status report following this template." The developer writes Darnell's steps into a `SKILL.md` file, bundles the hours script in the same folder, uploads it once and attaches it to a `messages.create` request for `claude-opus-5`. The model reads the playbook and follows it, and following a Skill sometimes means running its bundled scripts itself. The request has to enable the code execution tool, since on the API Skills run inside that tool's container.